A backend developer at a freight-booking company found a Python program that calls Claude and has been porting it to Go line by line. The compiler keeps rejecting the names that he guessed.

Anthropic's SDKs spell things differently in each language. The beta Managed Agents namespace for agents is one illustration:

```
Python:  client.beta.agents
Go:      client.Beta.Agents
Java:    client.beta().agents()
PHP:     $client->beta->agents
```

For exact syntax, the source to use is the `examples/` directory in the target language's own Anthropic SDK repository. An example written for another language's SDK should not be translated. Every SDK repository ships runnable programs in that directory, so the freight developer should set the Python file aside and start from `examples/` in `https://github.com/anthropics/anthropic-sdk-go`, where the code is already written for the Go SDK.